A craft brewery's tap-list app for iOS 27 asks Claude for tasting notes through Claude for Foundation Models, the Swift package that lets Apple's `LanguageModelSession` drive Claude. One of its developers has been carrying a small patch in a private copy of the package for a month and would like it merged so the copy can be deleted.

A merge is not possible for now. The package is in beta, and during the beta period its maintainers are not accepting pull requests from outside contributors. Bug reports are welcome, and they go to the issue tracker of the `anthropics/ClaudeForFoundationModels` repository on GitHub, at https://github.com/anthropics/ClaudeForFoundationModels. The developer turns the patch into an issue that describes the faulty behavior and how to trigger it, instead of opening a pull request.